**`name`, `description`, `input_schema`: the core of a user-defined tool**

`name`, `description` and `input_schema` make up a user-defined client tool in the Claude API, and an `input_examples` array may be added. The definition is placed in `tools`, a top-level request parameter. `name` has to match `^[a-zA-Z0-9_-]{1,128}$`, so it holds 1 to 128 letters, digits, underscores or hyphens, with no dots or spaces.

```json
{
  "name": "lookup_flight",
  "description": "Looks up the status of a flight by its flight number.",
  "input_schema": {
    "type": "object",
    "properties": {
      "flight_number": {"type": "string", "description": "The flight number"}
    },
    "required": ["flight_number"]
  }
}
```